**Deleting one subagent can upgrade another in Terraform**

Consider this list of agents to delegate to, managed with the Anthropic Terraform provider:

```hcl
subagents = { enabled = { predefined_agents = [
  { agent = { id = anthropic_beta_agent.reporter.id } },
  { agent = { id = anthropic_beta_agent.researcher.id } }
] } }
```

The researcher's entry took the latest version when first applied and has held it since, even if newer versions were published. Remove the reporter line, and the researcher's position shifts, so it takes the latest version again. Inserting an entry above it has the same effect. This is how `predefined_agents` entries with an `id` and no `version` behave.